**What's an AI pilot supposed to accomplish, according to Anthropic?**

Two things at once: show value quickly and build expertise. Anthropic's Enterprise AI Transformation Guide makes "Launch a pilot" the second step of its three-step approach to enterprise AI transformation, and describes it as the point where enterprises launch "carefully selected pilots that demonstrate value quickly while building expertise." Selection is part of the step, since the pilots are meant to be chosen with care. This stage follows "Lay the foundation," which covers strategy development, stakeholder alignment and governance, and it leads into "Scale impact," where the pilots that succeed are extended across the business.